An internal developer portal at a retail company needs a coding helper with a fixed name, model, set of instructions and tools. The .NET team wants to define that bundle in one place so their services can point to it.

In Claude Managed Agents (beta), that bundle is an agent: a persistent object created once and referenced by ID. The Anthropic C# SDK creates it with `client.Beta.Agents.Create`. The model goes in a `BetaManagedAgentsModelConfigParams` through its `ID`, the system prompt in `System`, and the tools in `Tools`:

```csharp
using Anthropic.Models.Beta.Agents;

var toolset = new BetaManagedAgentsAgentToolset20260401Params
{
    DefaultConfig = new() { PermissionPolicy = new BetaManagedAgentsAutoPolicy() },
};
var agent = await client.Beta.Agents.Create(new()
{
    Name = "Coding Assistant",
    Model = new BetaManagedAgentsModelConfigParams { ID = "claude-opus-5-6" },
    System = "You are a helpful coding assistant.",
    Tools = [toolset],
});
```

The team runs this in a setup step and stores `agent.ID` for the portal's sessions to use.